**Webhooks and session deletion for monitoring**

Webhooks and session deletion are the recommended tools for monitoring sessions and reviewing retention in Claude Managed Agents (beta). Use webhooks to raise an alert when a session goes idle, reaches its budget (its cost cap), or terminates, and check why an idle session went idle. Store the events you want to keep in your own logs, and delete sessions you no longer need.